The change-request skill in Anthropic's Operations plugin instructs Claude to apply a change management framework while it builds a request. That framework has four stages, numbered in order: Assess, Plan, Execute and Sustain. The skill calls it the "assess-plan-execute-sustain framework" and gives each stage its own list of questions or activities, running from what is changing and who is affected through to documenting lessons learned.